A rounding bug has surfaced in the invoicing system that Helen maintains. The code is ten years old, full of special cases, and she wants Claude Code to check its fix carefully before calling the job done.

She should raise the effort level, the Claude Code setting that trades token spend against capability. The `high` level is intended for work where verification matters or edge cases are likely, and fixing a bug in an existing codebase is a typical case:

```
/effort high
```

If Helen wants still deeper reasoning and accepts higher token spend, the next step up is `xhigh`. It is available on Fable models, Opus 4.7 and later, Sonnet 5 and later, and Haiku 5.5. On Opus 4.6, which lacks that level, `xhigh` runs as `high`.